Minutes before a demo, Gareth sends a first test request from his team's workspace and gets HTTP 503. He wants to know whether to wait or to start calling people.

The Claude Messages API (`POST /v1/messages`) response shows `storage_not_ready` in `error.details.error_code`, which means this workspace's storage isn't ready. The steps come in a set order:

1. Try again in a minute.
2. If the storage still isn't ready after 10 minutes, check its status under Storage destinations in the Claude Console.
3. Then contact the Anthropic account team.

Gareth waits a minute and resends. He notes the time of the first failure so he knows when the 10 minutes are up, and he opens Storage destinations in the Claude Console only if the error is still there at that point.